A kept thinking block on the Claude API, meaning one that stays in the context on a later request, counts at the length of the full thinking even if its `thinking` text is empty. Figures from Claude Opus 5.5 illustrate this. The first request had 64 input tokens and 505 output tokens, and 163 of those output tokens were hidden thinking. The request that followed had 583 input tokens.